KPMG's reasons for working with Anthropic, as Todd Lohr (KPMG US Vice Chair and Head of Client Technology & Innovation) gave them in a November 2026 interview, centered on shared values. He said KPMG had followed Anthropic very closely since its founding and found its mission intriguing from a partnership perspective "because we share a lot of the same values." Lohr added that trust is foundational at KPMG: clients expect it across audit, tax, and advisory, and it underpins confidence in the capital markets.